**Re-storing objects as `v1beta1` for self-hosted Claude Managed Agents on GKE: one run per namespace?**

No. The loop lists objects with `-A`, so it covers the whole cluster. For each of the four Agent Sandbox types, it prints every object's namespace and name and sends that object an empty merge patch:

```bash
for type in sandboxes.agents.x-k8s.io sandboxclaims.extensions.agents.x-k8s.io \
  sandboxtemplates.extensions.agents.x-k8s.io \
  sandboxwarmpools.extensions.agents.x-k8s.io; do
  kubectl get "$type" -A \
    -o jsonpath='{range .items[*]}{.metadata.namespace} {.metadata.name}{"\n"}{end}' |
    while read -r namespace name; do
      kubectl -n "$namespace" patch "$type" "$name" --type=merge -p '{}'
    done
done
```

If other applications on the cluster use Agent Sandbox, migrate their objects before you run it. It belongs after every environment's sandbox chart has been switched. Fix the cause of any refused patch, and repeat the loop until every line ends in `patched (no change)`.